Noah builds a news digest and restricts Claude's online lookups to a hand-picked list of sites. After he adds several more sites, the request stops working altogether and returns HTTP 400.

His list is the `allowed_domains` setting of a web search or web fetch tool. The Claude API's Messages API (`POST /v1/messages`) returns `domain_not_allowed` in `error.details.error_code` when that list includes a domain that these tools aren't allowed to use for this request.

Noah does not need to test the entries one at a time. The error has a `domains` field that lists the entries causing the rejection. He removes exactly those entries from `allowed_domains`, keeps the others, and retries the request.